Suppose a Python program has a Claude Managed Agents session and wants the agent's words as they are produced, without waiting for each model request to finish. It opens the session-level stream through the SDK's beta namespace and lists the event type to preview:

```python
stream = client.beta.sessions.events.stream(
    session_id=session.id,
    event_deltas=["agent.message"],
)
```

The list corresponds to the HTTP query parameter `event_deltas[]`, and the feature it switches on for this connection is live previews. The SDK keyword drops the brackets and is spelled `event_deltas`.